**Print on Demand Listings for Etsy: what the plugin is and what it contains**

Print on Demand Listings for Etsy is a plugin in the Claude marketplace on claude.com. Its job is the text of an Etsy listing: for print on demand products it writes the title, a set of 13 tags and the description. Several of its skill names shorten print on demand to "POD".

The plugin works with the seller's Printify shop, and the work follows a fixed order. Claude first reads the product, then researches keywords, then drafts the listing text. The draft goes back into the product in Printify only once the seller has approved it.

Six components make up the plugin. One is a connector called Makebox, which connects to mcp.makebox.ai. The other five are skills, each described with the kind of request it is meant for:

- check-design-rights
- check-pod-products
- find-pod-keywords
- write-many-pod-listings
- write-pod-listing

The skill that most closely matches the plugin's overall description is write-pod-listing. It handles a single print on demand product, for instance a T-shirt, a mug or a poster in Printify, and produces that product's Etsy title, its 13 tags and its description. As with the plugin as a whole, saving to Printify waits on the seller's approval.